**Same Python code, several deployments, and each one should send Claude API requests to a different host. Must I hardcode the address?**

No. The Anthropic Python SDK offers two ways to set the base URL, which is the address that the client sends its requests to. The first is the `ANTHROPIC_BASE_URL` environment variable, which suits your case: each deployment sets its own value and the code stays identical.

```python
import anthropic

client = anthropic.Anthropic()  # ANTHROPIC_BASE_URL set in the environment
```

The second is the `base_url` argument of `Anthropic(...)`, for when the address belongs in the code itself:

```python
client = anthropic.Anthropic(base_url="http://my.test.server.example.com:8083")
```

Either route configures the same setting, so choose the one that matches how your application is deployed.